Fatima wrote an agent definition for Claude Code whose header lists which tools the agent gets and which it is denied. The limits held when she worked in a live session. Now she wants to call the same agent from a script, and she needs to know whether they hold there as well.

As of Claude Code 2.1.119, they do. `--print` mode honors the agent's `tools:` and `disallowedTools:` frontmatter, the header fields of the definition, and this matches interactive-mode behavior. An agent run with `--print` therefore follows the same tool lists as it does in a live session.

A related change came in the same release: `--agent <name>` honors the agent definition's `permissionMode` for built-in agents. Fatima should confirm that the machine running her script has 2.1.119 or later before relying on either behavior.